The `code-explorer` agents of Anthropic's Feature Development Plugin study existing code during Phase 2 (Codebase Exploration) of the `/feature-dev` workflow. The plugin's README shows the kinds of task they are given, with placeholders in brackets:

- "Find features similar to [feature] and trace implementation"
- "Map the architecture and abstractions for [area]"
- "Analyze current implementation of [related feature]"